**Getting a Plugin version's files as a zip**

To obtain the stored `.zip` archive of a particular Plugin version, unchanged from how it is kept, request `GET /v1/organizations/plugins/{plugin_id}/versions/{version}/content` from the Claude API. Note that the Compliance API activity feed can record downloads of Plugins held in members' personal plugin marketplaces. This operation appears in the beta Organization endpoints as Download Plugin Version Archive.